During code review at an airline's IT department, someone spots this line in a tool that copies files out of claude.ai chats:

```python
kind = "generated" if file_id.startswith("claude_gen_file_") else "upload"
```

It misroutes some files. In the Compliance API's Get chat messages response, the `generated_files` array (files the assistant made through tool use) can hold both `claude_gen_file_...` and `claude_file_...` IDs. A spreadsheet listed there as `claude_file_01Qm7RzKdTgWnYbVx3HcLpE5` would be treated as an upload.

For downloading content or getting metadata, IDs are opaque strings. The endpoint is chosen by where the ID came from, so the tool should record the array name (`files`, `generated_files` or `artifacts`) next to each ID and route on that.

There is one exception: the prefix matters when deleting files that Claude gave a user. Retrieval needs a Claude Enterprise Compliance Access Key with `read:compliance_user_data`; deleting also requires `delete:compliance_user_data`.